An IT lead at a cleaning contractor has been asked to approve a new add-on for Claude that would read the company's staffing data. Before saying yes, he wants to know whether anyone has confirmed who actually built it.

The Claude marketplace listing for the Celayix plugin answers that. Its developer tier is "Verified", and it is marked as made by Celayix. According to the marketplace, Verified plugins come from developers whose identity Anthropic has verified. So the label tells him that Anthropic has verified the identity of the developer behind the Celayix plugin, which queries Celayix workforce management data such as employees, shifts and time off from the LLM. He can see the tier on the listing itself, where a "Learn more" link accompanies the explanation of what Verified means.